**Where do the $/MTok numbers in an eval estimate come from? I'm new on this project and not sure how we even reach Claude.**

Settle that question first, because the provider decides which prices apply. An app that calls Claude first-party is costed with first-party Claude pricing. One that runs on Bedrock, Vertex or another provider is costed from that provider's rate card, so ask whoever has it for a copy. $/MTok means dollars per million tokens, with one price for input and another for output. Dollars per full run are then the token counts measured in your pilot run's `usage`, multiplied by the per-token prices of the provider the app really uses.